Daniel's internal operations assistant shows a spinner while Claude works. He currently hides it after a few seconds of silence, which cannot tell a finished answer from one that failed or was cut off.

An Agent SDK session with streaming input, which stays open for several messages, marks the end explicitly. Claude closes every response with a result message, and that message's `subtype` field says how the response ended, for example `success` or `error_during_execution`.

In TypeScript, with `messages()` as his async generator of user messages:

```typescript
for await (const message of query({ prompt: messages() })) {
  if (message.type === "result") {
    console.log(`Response finished: ${message.subtype}`);
  }
}
```

The Python SDK delivers the same signal as a `ResultMessage`, which he detects with `isinstance(message, ResultMessage)` inside a `receive_response()` loop and reads through `message.subtype`.